**A conversation before a weekend project with the Claude API**

Noor wanted to build a recipe-scaling app over the weekend and asked her colleague Dan what it would take to begin calling the Claude API.

**Noor:** I registered an account last night. I assumed it would come with a small balance to play with.

**Dan:** It doesn't. New Claude API accounts include no free credits, and the API has no free tier to fall back on.

**Noor:** Then I have to pay before I start?

**Dan:** That depends on whether you subscribe to one of three Claude plans. Max, Ultra, and Team each include monthly API credits. Someone on one of those plans can claim the included credits and get started that way, as an alternative to buying credits.

**Noor:** Is that how you started?

**Dan:** Yes. I have a Max plan, so I claimed the monthly API credits that come with it. Claiming them is a step the plan holder takes.

**Noor:** I don't have any of those plans. Could I turn on a trial?

**Dan:** There is no self-serve trial. The trial conversation with Anthropic's sales team is for people evaluating the API for enterprise use, and a personal recipe app isn't that.

**Noor:** What's left for me?

**Dan:** Buying credits. With no Max, Ultra, or Team plan and no enterprise evaluation, your way in is a purchase on the Billing page of the Claude Console. The minimum is $5 USD.

Noor opened `platform.claude.com/spending/billing`, bought $5 USD of credits, and went back to her app.